A sailing club's planning app must fetch live conditions before advising members. On Claude Opus 5, the code compelled a call to `get_weather`. The developer is moving to Claude Opus 5.5, where that request returns a 400.

Claude Opus 5.5 rejects `tool_choice` types `any` and `tool`, as do Claude Opus 5.6, Claude Sonnet 5.6 and 5.5, Claude Fable 5.2 and 5.1, and Claude Mythos 5.2 and 5.1. The replacement has two parts. First, send the value that lets Claude decide:

```json
"tool_choice": {"type": "auto"}
```

Then state the expectation in the prompt, for example "Use the get_weather tool to answer".

Since `auto` does not guarantee a call, the app needs one more step. It checks whether the response contains a tool call and retries the request if Claude answered without one.